A freelancer has a new laptop and a contract to add Claude-written product descriptions to a furniture shop's catalog. The client insists that the calls go through Google Cloud, and he wonders what must exist before he writes any code.

For Claude Models on Google Cloud (Google managed), which Google operates within Agent Platform, two things come first. He needs a Google Cloud project that can use Agent Platform, and Google Cloud's "Anthropic Claude models on Agent Platform" page gives the setup steps. Because he will develop locally, he also needs the gcloud CLI, Google Cloud's command-line tool, installed on the laptop.

These two items are not the whole list. The calling identity also needs Google Cloud credentials and an IAM role that includes the `aiplatform.endpoints.predict` permission.